**From a developer's notebook: first week with an MCP tunnel**

*Monday.* I want Claude Managed Agents to use our internal FastMCP server, so I am trying MCP tunnels on Claude Platform, which are in research preview. As a first-timer I began with the quickstart: Docker Compose, a sample MCP server, and a tunnel working locally before any production setup.

*Tuesday.* Production will be a single VM, so Docker Compose stays. Had we been deploying to Kubernetes, the Anthropic Helm chart would have been the route.

*Wednesday.* Worked out the address. The host is `<subdomain>.<your-tunnel-domain>` and comes from the tunnel. The path belongs to the upstream server, because the tunnel's proxy forwards it without changes. FastMCP's `streamable-http` transport serves at `/mcp`. Note for the next server we add: check its documentation, as it could serve at `/` or a custom path.

*Thursday.* Built the agent in the Claude Console. On the Sessions page (`platform.claude.com/sessions`) I created a session and chose **Create new agent**, which made the MCP server list editable. Clicking **MCP server** under **MCP servers** gave me a dropdown with our tunnel listed above the public connector catalog. It appears there because it is in the session's workspace and has at least one active certificate.

*Friday.* Filed tickets for the security work that stays with our organization:

- manage the server certificate and renew it before expiry
- configure OAuth on each MCP server
- restrict network access for the proxy and for the MCP servers
- notify Anthropic if we ever suspect a breach